To be thorough, Fatima wrote the supported Claude Code versions for her lab's data plugin in two places: the plugin's own `plugin.json` and its listing in the marketplace file. Researchers on an older Claude Code were then shut out, even of a tagged early release that had never stated any version limit.

That setting is the `engines` range, and it belongs in `plugin.json` only. Claude Code v2.1.323 or later can offer an earlier compatible release to users outside the newest release's range. If the marketplace entry carries `engines`, however, Claude Code applies the entry's range to an earlier release that sets none, which can exclude the very users that release is meant for.

Fatima removes `engines` from the marketplace entry and keeps it in `plugin.json`. The guidance covers `github`, `url`, `git-subdir`, and relative-path sources.